**Worked example: sizing a fixed fleet and choosing an idle limit**

A team runs Claude Code cloud sessions on its own runners through a self-hosted environment, a public beta feature of Team and Enterprise plans. At peak, six engineers and two Claude Tag agents are active together. A cloud scheduled task also starts a new session every hour.

*Replica count.* Each runner locks to one owner, meaning one user or one Claude Tag agent. Eight concurrent owners need at least eight replicas. Someone proposes two runners with `--capacity 4` instead, but that does not work: `--capacity` lets one owner's sessions run in parallel and does not share a runner among owners.

*Idle limit.* The time should exceed the pauses people take mid-task and be short enough that each scheduled run is released before the next begins. The engineers rarely step away for more than 20 minutes, and the task repeats every 60, so 30 minutes satisfies both bounds. The operator adds this to every runner:

```text
--release-idle-session-min 30
```

Each runner now releases any session that stays idle for 30 minutes, regardless of whether the scheduled task or a person started it. The exception is a session held with `--hold-idle-file` for processes it left running.

*Consequences to plan for.* An engineer who returns after an hour and sends a message gets the session back, but any work it had not pushed is gone. The operator tells the team about this before the rollout. A runner that releases its last session also begins a normal exit, so the operator configures the supervisor to restart it on a fresh filesystem.